Claude Opus 4.5, Claude Sonnet 4.6, and Claude Haiku 5.5 are the lowest versions in their families listed for programmatic tool calling, the feature that lets Claude call your tools from code in a code execution container. The same three floors hold in the Messages API on the Claude API, Claude Platform on AWS, Claude Models on Google Cloud (Anthropic managed), and Microsoft Foundry (hosted on Anthropic). Claude Haiku 4.5 sits below its family's floor: it accepts `code_execution_20260120` and later tool versions but doesn't support the feature.